Halfway through tagging a stock-photo archive, an agent goes quiet with the stop reason `budget_reached`. The developer's recovery script creates a fresh session and replays the instructions, repeating work already paid for.

Claude Managed Agents (beta) keeps the paused session, with its history and sandbox. It continues after one session update that either changes the cap or removes it. In Python, a change to $5 (the amount is in cents) looks like this:

```python
client.beta.sessions.update(
    session.id,
    budget={
        "type": "limit",
        "max_list_cost": {"amount": "500", "currency": "USD"},
    },
)
```

The new cap must be strictly above the cost consumed so far. Once the update is accepted, the work that the budget paused resumes by itself, and the client sends nothing more. Workflow runs that an interrupt paused are the exception and stay paused. Removing the cap also resumes work, but that session can't be given a budget again.